Diego switched his runner to `--server-auto-mode-lists all`, yet sessions behave as if no auto mode rules arrived. He has been hunting for another flag that turns them on.

No such flag exists on the Claude Code self-hosted runner, which is in public beta on Team and Enterprise plans. Anthropic's control plane decides whether to ask the runner to apply its auto mode classifier rule lists, and no runner setting makes it ask. When it doesn't, sessions get no list, whatever value `--server-auto-mode-lists` has.

Diego can find out which case he is in by starting the runner with debug logging:

```
claude self-hosted-runner --log-level debug
```

Each session then produces a log line containing either `the server asked this runner to apply` or `the server did not ask this runner to apply the auto mode lists it sends`.